**Q: Which tool type do I need so Claude's sandbox keeps interpreter state and can call my tools from code? I'm on the August 2025 one now.**

Move from `code_execution_20250825` to `code_execution_20260120` or a later version of the Claude API's code execution tool, such as `code_execution_20260521`. The `code_execution_20260120` version is the one that adds both features: programmatic tool calling, where code in the sandbox calls the other tools in your request, and REPL state persistence, which depends on it.

```python
tools=[{"type": "code_execution_20260120", "name": "code_execution"}]
```

One model is an exception. Claude Haiku 4.5 accepts both newer tool types, but neither feature is available on it. On Claude Haiku 4.5, `code_execution_20260120` and `code_execution_20260521` behave like `code_execution_20250825`, giving you Bash commands and file operations only.